**Postmortem: misplaced highlights in a chat app built on Claude API citations**

*Background.* A study assistant calls `claude-opus-5-6` through the Messages API with citations enabled. Citations are pointers from a claim in the answer to a passage in a supplied document, and the app highlights each cited passage. Students can add documents at any turn.

*Symptom 1: the wrong file opened.* A student uploaded two documents in the first message and one more in the third. A citation with `document_index` 2 crashed the viewer, which had numbered each message's documents from zero. The API numbers all document content blocks in the request as one 0-indexed list that spans every message, so index 2 was the third-turn upload.

*Symptom 2: one character too many.* The viewer treated end values as inclusive. A plain text citation appears in a text block's `citations` list in this shape:

```json
{
  "type": "char_location",
  "cited_text": "The grass is green. ",
  "document_index": 0,
  "document_title": "My Document",
  "start_char_index": 0,
  "end_char_index": 20
}
```

The end is exclusive, so this covers characters 0 through 19. The next sentence, "The sky is blue.", is cited as 20 to 36.

*Audit of the other formats.* PDF page numbers start at 1, while content block indices start at 0 and point into a custom content document's `content` list. Both have exclusive ends as well, so a page range of 3 to 5 means pages 3 and 4.

*A rejected change.* One engineer proposed deleting `cited_text` from the history to save tokens. That saves nothing, because `cited_text` passed back in later turns is not counted toward input tokens. It isn't counted toward output tokens either: citations are generated in a standardized internal format and then parsed into quoted text and location indices.